# Code Review: Claude Code Configuration for an Enterprise Organization

**Change 1: `managed-settings.json`**

```json
{
  "disableWorkflows": true
}
```

*Reviewer:* This switches off dynamic workflows, the Claude Enterprise feature that runs large engineering tasks end to end in one Claude Code session, for the whole organization, and it holds both before and after June 8, 2026. Your description says the migration group keeps access through its custom role. It won't. For each user, the more restrictive of managed settings and custom role permissions applies, so this line removes access regardless of the role. For per-group access, drop it and grant or restrict the capability at the role level, remembering that this affects only members whose role is "Custom." After June 8, an owner can also toggle Workflows off for everyone under Organization settings > Claude Code.

**Change 2: allow list entry in `.claude/settings.json`**

```
"Bash(atlassian-api:*)"
```

*Reviewer:* Claude Code permissions use pattern matching, and this should work, but it may need exact command matching. If the rule isn't respected, look at the global `~/.claude/settings.json` and the local files, including `settings.local.json`. Choosing "Yes, and don't ask again for similar commands" at the prompt is a way to build the list up gradually.

**Change 3: new subagent configuration file with no `tools` field**

*Reviewer:* Omitting `tools` is valid, and it means this subagent inherits all tools from the main thread. You wrote that it should use only a couple of MCP tools. In that case add the `tools` field and name those tools as a comma-separated list.